Four hundred subtitle-translation jobs errored out while a video studio's encryption key was disabled for an afternoon. The developer plans to turn the key back on and wait for the missing translations to arrive.

The first half of that plan is right. The studio's Claude Platform workspace uses a customer-managed key (CMEK), a key kept in the studio's own key management service that Anthropic encrypts data with, available through Enterprise Frontier Safeguards (beta) or Enterprise Data Controls. After a revoke or disable, recovery means re-enabling the key or restoring Anthropic's access to it.

Waiting won't bring the translations, though. Requests that failed in the meantime aren't retried, so the developer has to send those four hundred jobs again. Retention periods also keep running while the key is off; the disabled afternoon counts toward them like any other.